**Where Claude for Word chat history lives**

*I chatted with Claude in Word on my desktop, then opened my laptop and nothing was there. Also, will reinstalling the add-in wipe my old chats?*

Claude for Word keeps chat history locally in your browser using IndexedDB, and that history is not synced across devices. Your laptop therefore does not show conversations held on your desktop. Reinstalling the add-in does not remove the history, and neither does switching between Claude add-ins. If you want it gone, clear it from Settings in the add-in, which you can do at any time. Clearing removes only the browser copy, not any messages or attached files that Anthropic keeps.